**With the Zoom Windows Meeting SDK, I can use `GetMyCameraController()` to control another participant's camera too, can't I?**

No, that getter is for the local camera device. The remote camera is reached through `GetMeetingCameraHelper()`. Both are called on the video controller, which you get from `IMeetingService` with `GetMeetingVideoController()`. A third helper hangs off the same controller: `GetSetVideoOrderHelper()`, which handles the order of videos in the gallery. The three paths therefore share their first step and differ in the last one, with `GetMeetingCameraHelper()` for the remote camera, `GetSetVideoOrderHelper()` for gallery order and `GetMyCameraController()` for your own device.